Marisol runs a small landscaping company and keeps forgetting which client walk-throughs fall on which morning. She wants one short report that tells her what she has promised people this week and what is coming next.

The business-pulse skill in Anthropic's Small Business plugin, published in the GitHub repository anthropics/knowledge-work-plugins, has a Commitments section for this. Claude fills it from Google Calendar using the `list_events` tool. One view is filtered to the current week and surfaces meetings with customers, deadlines and important holds. A second view looks ahead over the next 7 days and highlights anything involving external parties. For Marisol, a client walk-through in the current week would appear among the key items as a customer meeting, and an appointment with an outside supplier would be highlighted in the forward-looking view.